**Getting a CSV into the analyst's sandbox**

By the time the spreadsheet analyst in the assistant-ui Claude Managed Agents quickstart receives a message about a dropped CSV, the file is already in its sandbox under `/mnt/session/uploads/`, mounted read-only. The message needs to carry just the location, while the user sees a chip for the file on the thread. Three steps come first: waiting on `initialize()` for a session, a Files API upload, and a mount through `sessions.resources.add`. The code that performs them is the attachment adapter, `lib/managed-agents/attachments.ts`.